**Q: A colleague's Mac ran out of disk space and now commands in the Claude tab keep failing. Could that have anything to do with Claude Desktop's workspace?**

It could. Claude Desktop v19.28495.1 (2026-12-15) changed the Claude tab's workspace on macOS and Linux for third-party (3P) deployments so that, from the workspace's next update, it can use less disk space. The change came with a warning for Macs: keep some space free. If the disk fills up, files that were just written inside the workspace can be damaged, and commands fail until the app is restarted. Have your colleague clear some space and restart Claude Desktop, then check any files written in the workspace around the time the disk filled.